A business that wants use cases, timelines, and lessons for rolling out Claude Cowork can find all three in one Anthropic document. Some of the lessons come from Anthropic's experience and some from other organizations, and the stated aim is practical help with deployment across a business. That document is the guide titled "Deploying Claude across your organization: How Anthropic uses Cowork".